"What does Claude actually get to touch?" asks the lead of a museum's small tech team. She wants an agent to read auction listings on public sites and, separately, to update records in a collection catalog that exists only as an installed desktop program.

Claude Platform has a tool for each setting. With the browser use tool, Claude navigates webpages, reads them, and interacts with them, which matches the auction listings. With the computer use tool, Claude is sent screenshots of a desktop and acts through the mouse and keyboard, which matches the catalog program.

Both tools can be run from Anthropic's Python or TypeScript SDK through the browser toolset and the computer toolset, which are in beta. In either case her team provides a driver that operates the browser or desktop, and a supported model such as `claude-opus-5-6` issues the calls.